The Compliance API on Claude Platform includes a Security posture endpoint, which reports how one organization's security controls stand. A control is an item such as single sign-on or directory sync. The endpoint evaluates the controls when the request arrives, so the answer reflects that moment, and it returns one entry for each control that it covers. Coverage is broad but not complete: most of the organization's security controls have an entry, and some do not. Calls need the Compliance API enabled and a Compliance Access Key that covers the organization.